**Remote scaffolds in `build-mcp-server`**

The reference `build-mcp-server` skill, the entry point of the `mcp-server-dev` plugin, includes scaffolds for Model Context Protocol (MCP) servers on the remote Streamable HTTP path, which is its default for servers that wrap a cloud API. The scaffolds cover Cloudflare Workers as well as portable Express/FastMCP setups.